Start with a fresh, empty directory when you need a successor to the certificate authority (CA) and key that you supplied to a Claude Enterprise MCP tunnel. The new CA serves this tunnel only. Its `ca.key` shouldn't stay in that directory: after you check the new server certificate and restart or reload the proxy, transfer it to your secrets manager. The key and its certificate, `ca.crt`, come from a single `openssl req` command:

```bash
(umask 077; openssl req -x509 -newkey ec -pkeyopt ec_paramgen_curve:secp384r1 \
  -pkeyopt ec_param_enc:named_curve -nodes -sha384 -days 1825 -keyout ca.key -out ca.crt \
  -config <(printf '%s\n' '[req]' prompt=no distinguished_name=dn x509_extensions=ca \
    '[dn]' 'CN=MCP Tunnel CA' '[ca]' basicConstraints=critical,CA:TRUE,pathlen:0 \
    keyUsage=critical,keyCertSign,cRLSign subjectKeyIdentifier=hash))
```